An event-catering agent drafts menus and staffing plans, and its maintainer learns of bad runs only when a client complains. It calls Claude through Claude Platform on AWS and uses server tools, which the API runs.

OpenTelemetry tracing shows each step of a run as a span. Two Anthropic partners worth comparing both describe themselves around agents. Amazon CloudWatch Omni is for building, observing, evaluating and optimizing agents. Braintrust is an active observability platform for agents. Traces go to either over the OpenTelemetry Protocol (OTLP).

Server tools and each model run within a request appear only with API tracing, which supports Claude Platform on AWS, the Claude API and Claude Models on Google Cloud (Anthropic managed). An Admin adds the destination in the Claude Console or with the Admin API. Setting up SDK tracing too puts both sets of spans in one trace.